The Sessions and Environments APIs are both in beta on the Claude API, and both deal with agent sandboxes. Stateful agent sessions are run in managed cloud sandboxes by the Sessions API. Sandbox templates for those sessions are configured with the Environments API. Their endpoints are:

```
POST /v1/sessions
GET  /v1/sessions/{id}/events/stream
POST /v1/environments
GET  /v1/environments
```